**Design note: treating MCP notifications as a general mechanism**

*Context.* A team is building an assistant that acts as a Model Context Protocol (MCP) host under protocol version 2026-07-28. The host creates one MCP client for each MCP server. The open question is whether change handling should be a feature for tools only or a general part of the host.

*Decision.* The team builds it as a general part, with tool changes as the first case.

*Why general.* The MCP notification pattern is not limited to tools. It extends to other MCP primitives, the kinds of things that clients and servers offer each other, and this enables comprehensive real-time synchronization between clients and servers. A client names the event types it wants in the `notifications` filter of a `subscriptions/listen` request. Every notification on the resulting stream carries `io.modelcontextprotocol/subscriptionId` in `_meta`, which lets the host match each message to the subscription that produced it.

*Why react in real time.* One purpose of MCP notifications is real-time collaboration, meaning AI applications that stay responsive and adjust when their context changes. Tools show the benefit concretely. Suppose a server gains new functionality while a user is in the middle of a conversation. When the host refreshes its tool registry in response to `notifications/tools/list_changed`, that conversation has access to the latest set of tools, and the LLM can adapt to the new functionality as it becomes available.

*Limits accepted.* A server may honor only a subset of the requested filter, omitting unsupported notification types from its acknowledgment. Tool list notifications also require the server to have declared `"listChanged": true` in its tools capability. Delivery is best effort, so the design keeps polling alongside the stream.